**Q: I gave someone a billing admin permission through a Claude Enterprise custom role. Do I also need to flip an org-wide toggle for it, like I do with features?**

No extra toggle is needed. The four-level precedence chain in Claude Enterprise (platform-level overrides, the organization-level setting, custom role permissions, and the user-level setting) applies only to capabilities such as chat, Claude Code, or web search.

Admin permissions, which open administrative areas like billing, identity, or privacy, work differently. They aren't gated by an organization-level toggle or by the member's own settings. If a member's custom role grants an admin permission, the member has that access. The usual condition for custom roles still holds: the person's role must be set to "Custom" for the role to apply to them.